**The compiler wants a field that real calls can leave out**

Chloe writes test fixtures for an agent that watches a sensor stream. TypeScript rejects her fixture for a missing `timeout_ms`, yet she has seen calls without that field go through.

Both observations are right for the built-in `Monitor` tool in the TypeScript Agent SDK, which runs a background source and delivers each event to Claude. Its input type is:

```typescript
type MonitorInput = {
  description: string;
  timeout_ms: number;
  command?: string;
  ws?: {
    url: string;
    protocols?: string[];
  };
};
```

The exported type marks `timeout_ms` as required because the schema fills in the default, which is 300000 milliseconds. A call that omits it still validates. Chloe adds `timeout_ms: 300000` to her typed fixtures and doesn't treat its absence from a call as an error. Each fixture sets exactly one of `command` or `ws`, and `ws` requires Claude Code v2.1.195 or later.